**`/install-github-app` and `@claude` in code reviews**

`/install-github-app` is the Claude Code command that installs the GitHub Action. Once it is installed, reviewers can tag `@claude` in pull request comments to add learnings to `CLAUDE.md`, the team's shared file of rules for Claude, as part of the review:

```
nit: use a string literal, not ts enum  @claude add to CLAUDE.md to never use enums, always prefer literal unions
```

The practice is called "Compounding Engineering", because each correction makes every future session better.